**Q: My parity check in the Claude Code Migration Kit reports divergences on nearly everything. That means the translation is badly broken, doesn't it?**

Probably not. The kit's advice from early testing is to debug the referee, the check that compares old and new behavior, before believing its verdicts. Its README says, "A referee that fails everything is usually broken, not right." In one early test run, all of the reported divergences were false. They traced to two comparator bugs, and none traced to the port. One bug was in whitespace handling, and the other was JSON.stringify converting NaN/-Infinity to null. Inspect the comparator first, then turn to the translated code.